A plant manager notices that a quote request with no lead-time requirement is left to the buyer's judgment, while a disagreement over a drawing's version halts everything. She asks what separates the two cases.

The `supplier-quote-request` skill in the Claude for Manufacturing plugin makes only two findings into gates rather than warnings: revision mismatch and restricted data. Both produce harm that lands somewhere other than where the mistake was made, either with a supplier who built to the wrong print or as a compliance exposure that the plant carries. Neither is visible until much later. Everything else the skill finds goes on the missing-items list, and the user decides. The missing lead-time requirement is the skill's own example of that second group: it produces a worse bid, and that is visible immediately.